Gardeners on a seed-swap app write short notes with each offer. The developer's weekly Python job loops over the notes and calls the Claude API once per note, although nothing needs an instant decision.

A function like `batch_moderate_messages` moderates the whole list with a single `client.messages.create` call. One user prompt holds both the messages and the unsafe content categories. In this shortened version, `client` is the Python SDK client:

```python
def batch_moderate_messages(messages, unsafe_categories):
    unsafe_category_str = "\n".join(unsafe_categories)
    messages_str = "\n".join(
        [f"<message id={idx}>{msg}</message>" for idx, msg in enumerate(messages)]
    )
    assessment_prompt = f"""Determine the messages to moderate, based on the unsafe categories outlined below.

Messages:
<messages>
{messages_str}
</messages>

Unsafe Categories:
<categories>
{unsafe_category_str}
</categories>

Respond with ONLY a JSON object, using the format below:
{{"violations": [{{"id": <message id>, "categories": [list of violated categories], "explanation": <Explanation of why there's a violation>}}]}}
Do not include markdown formatting or code fences in your response."""
    response = client.messages.create(
        model="claude-haiku-4-5-20251001",
        max_tokens=2048,
        messages=[{"role": "user", "content": assessment_prompt}],
    )
    text_block = next(block for block in response.content if block.type == "text")
    return json.loads(text_block.text)
```

The whole week's group now costs one request. Bigger groups can be cheaper but might slightly reduce quality.